A volunteer is writing the video room for a community choir's remote rehearsals. Singers need sound when they arrive, and each of them needs a button to go quiet while the conductor speaks. The Zoom Video SDK for Web provides two pairs of methods on the media stream.

```javascript
// Start/stop audio
await stream.startAudio();
await stream.stopAudio();

// Mute/unmute
await stream.muteAudio();
await stream.unmuteAudio();
```

Audio is started with `startAudio()` and stopped with `stopAudio()`. Muting has its own pair, so the volunteer wires the quiet button to `muteAudio()` and `unmuteAudio()`. All four are called with `await`, because the Zoom plugin's guide describes every SDK operation as async. The `stream` object is the result of `client.getMediaStream()`, and it is available only after `client.join()` completes.